If the Compliance API is off, a whole family of Enterprise Admin API key scopes stops working in Claude Enterprise. The family has four members. Three deal with user and organization data: `read:compliance_user_data`, `delete:compliance_user_data`, and `read:compliance_org_data`. The remaining one is what an integration selects when it needs the Activity Feed, and its name is `read:compliance_activities`.